An application that changes effort mid-conversation on the Claude API, using the beta per-message effort feature, cannot assume the same support after a move to Bedrock. Some models that the Claude API supports are missing from both Bedrock lists, the one for Amazon Bedrock and the one for Amazon Bedrock (`bedrock-runtime`). The three absent from both are Claude Haiku 5.5, Claude Sonnet 5.5 and Claude Opus 5.